During code review on a fantasy-football lineup helper, a teammate notices the empty "data retention status" line in the team's pull request template. The change under review lets players watch a summary of Claude's reasoning before the lineup advice appears, and the author had left the line blank.

The feature in question is streaming thinking summaries on the Claude API, turned on by setting `display` to `"summarized"` in the request's `thinking` field, as in `thinking={"type": "adaptive", "display": "summarized"}`. Its status is eligible for zero data retention (ZDR). One qualification belongs on the same line: restrictions apply to Covered Models.

An accurate entry therefore has two parts: "ZDR eligible; restrictions apply to Covered Models." Writing only "eligible" would drop the exception. Because the restriction is tied to models, the author should also check whether the model the helper calls is a Covered Model.